**Resolving conflicting group limits**

A Claude Enterprise user might sit in both an "Engineering" group and a "Sales" group, each carrying a different monthly spend limit. The admin chooses whether such a user gets the higher amount or the lower one, and the default limit for the user's seat type is weighed in the same comparison. That choice is made with the Multi-group spend limit setting, found under Spending defaults.